More than half of roughly 2,500 Claude Code users at one telecommunications company sat outside its engineering teams. The company was Cox Communications, a 15,000-employee U.S. broadband provider, and the adoption figure appears in the Claude customer case study published on June 29, 2026 about Cox's work with Claude and its partner Accenture.